Anthropic's review is normally part of opening a Linked billing app (Claude Platform OAuth, beta) to customers: you publish the app and Anthropic examines it. The step doesn't apply to every developer. When Anthropic invoices your organization for its API usage, an arrangement known as invoiced billing, the app that you publish skips the review.